With a week set aside to prototype automatic sorting of skier emails, a ski resort's only developer wants everything ready on Monday morning. What has to be in place before writing a ticket routing prompt for Claude?

Four things are prerequisites:

* **The Anthropic SDK**, installed.
* **A credential for the Claude API.** CLI sign-in is an option on the developer's own machine, and Workload Identity Federation is an option for a service.
* **The existing support ticketing system.** The developer needs access to the resort's help desk tool and also familiarity with it.
* **A sample set of historical support tickets**, used for testing.

For the resort, that means signing in through the CLI on a laptop for the prototype, getting a help desk login from the guest services lead, and exporting a batch of last season's lift pass and rental emails to test against.